Only a research institute's own members can log in with Claude to its microscope-booking tool. The institute now wants visiting scientists to register when they add the tool's connector in Claude.

In the Claude Console, the OAuth app's **Settings** tab shows **Who can link** as **Limited to your organization**. To prepare this app for sign-up from a connector, the developer opens the app to other people.

The change can affect current users. Opening the app can stop members of the organization who aren't test users from signing in until Anthropic approves the app. Staff who book microscopes through Claude login could lose that sign-in for the period, so the developer warns them before going ahead. Signing in with Claude is a Beta Service; its behavior can change, and it might not be suitable for production use.